Claude Fable 5.1 (`claude-fable-5-1`) makes three breaking changes from Claude Fable 5. First, forced tool use, meaning `tool_choice` set to `any` or `tool`, returns a 400. Second, thinking blocks are bound to the model that produced them: only Claude Mythos 5.1 and the later Claude Fable 5.2 and Claude Mythos 5.2 can also read them, and other models drop them. Third, editing earlier turns invalidates thinking blocks, a behavior called "preserved thinking".